Twice a year, a security analyst at a drone mapping startup walks through its Claude Enterprise setup. He wants a script that looks at members, plugins and connectors with no ability to alter any of them, and he would rather not assemble a permission for each area.

The scope built for this is `read:org_audit`, which an Enterprise Admin API key can hold. Unlike scopes that belong to one API, it spans several, including the read endpoints of Admin API user management and the Compliance API. It is read-only and meant for security audits.

The analyst has to go to the primary owner, the only person who can create a key with this scope. He should also know its breadth: where the Compliance API is enabled, it reads members' chats and files. Its Connectors API coverage is in beta, and the Spend Limits API is not covered.